Lucía is building a transcript viewer for a property management company whose tenants report repairs to an agent on Claude Managed Agents. She needs to know where the events sit in the response and what order they arrive in before she writes any sorting code.

When she calls the beta List Session Thread Events endpoint of the Claude API (`GET /v1/sessions/{session_id}/threads/{thread_id}/events`), the events come back in a field named `data`. That field is an optional array of `BetaManagedAgentsSessionEvent` objects, the event type for Managed Agents sessions, and it holds the events for the requested thread. The array is ordered by `processed_at`, the timestamp on an event, for example `2026-03-15T10:00:00Z`.

Lucía's viewer can read `data` and rely on that `processed_at` ordering. Because the field is optional, her code should also handle a response without it.